`read:compliance_user_data` is the Compliance API scope for these endpoint families: chats, files, projects, project attachments, sessions, users, and group members. It is carried by a Compliance Access Key, which is created in claude.ai. Deleting through the content endpoints calls for a further scope on the Compliance Access Key, `delete:compliance_user_data`.